A company with three linked Claude Enterprise organizations needs three separate keys to sign members out of each through the beta Claude Admin API endpoint, and the primary owner of each organization creates that organization's key. Doing so in advance avoids waiting for a key after a device goes missing. Finding the member's ID from an email address with that key is possible if `read:members` was also selected. The reason for separate keys is that an Enterprise Admin API key with `write:members` is valid only in its organization of origin.